# How to prepare a Claude Tag gateway before registering it

A Claude Tag gateway is a service you host so that Claude can call internal systems with a signed identity token instead of a stored credential. Registration comes last, after the steps below.

1. **Confirm your role.** You must be an organization Owner, or an admin with full Claude Tag management permission.
2. **Count your addresses.** An organization may register at most 5, and gateways and authorization-server audience addresses share that total.
3. **Choose a valid address.** It has to be public HTTPS with a domain name on the standard HTTPS port, for example `https://gateway.example.com`. The console refuses an address with a path, port or trailing slash, an IP address, a private-network name, an Anthropic-owned host, or a cloud token-exchange host.
4. **Allow outbound access** from the gateway to `https://identity.anthropic.com`, where it fetches Anthropic's signing keys.
5. **Copy the values.** In the admin settings sidebar, open **Federated agent access** under **Claude Tag** (claude.ai/admin-settings/claude-tag/federated-cloud-access). In **Gateways**, click **Connect a gateway**. The **Set your gateway to accept these values** card appears immediately and does not depend on the address. Copy **Issuer**, **JWKS URL**, **Subject prefix** and **Control subject**. The **Tenant ID for tokens** row holds your organization ID.
6. **Click Cancel.** The gateway gets registered only after it is deployed.
7. **Deploy.** If you build on Anthropic's sample gateway (github.com/anthropics/claude-tag-wif-gateway-sample, Python, Apache 2.0), put TLS termination in front of it, since it listens on plain HTTP. In `config.yaml`, set `audience` to the public address you will register, and add a `principals` entry for the Control subject, the reserved test identity used only for the console's connection check, with `allowed_services: []`.